An email from a client lands in Graham's inbox at an advisory firm: they want a full report on an industry, including what drives it, which companies matter and where it is heading. The same week, a colleague is starting coverage of a sector for the first time.

Both tasks fit `sector-overview`, one of the components of the Market Researcher plugin in the Claude marketplace. It creates comprehensive industry and sector landscape reports that cover market dynamics, competitive positioning, key players and thematic trends. Those four topics answer the client's questions about drivers, important companies and direction. The plugin's listing gives client requests and sector initiations among the uses of `sector-overview`; Graham's job is the first kind and his colleague's is the second.